**`call.input.get("timeout_seconds")` in the hold calculation**

`call.input.get("timeout_seconds")` reads the optional time limit that Claude put in a `wait` call. Anthropic's Python loop for async tools on the Messages API uses it to shorten a hold, the period in which the `wait` call stays unanswered:

```python
limit = MAX_WAIT_SECONDS
for call in calls:
    timeout = call.input.get("timeout_seconds")
    if isinstance(timeout, int):
        limit = min(limit, timeout)
```

A value counts only if it is an integer. Because of `min`, it can lower the limit but never lift it above `MAX_WAIT_SECONDS` (600), and the smallest value applies when there are several `wait` calls.